A mobile developer works in Claude Code every day and assumes that steady use keeps her claude.ai login fresh. She even opens a short session on weekends to keep it alive.

The habit has no effect, because using Claude Code doesn't extend a stored claude.ai login. What renews it is signing in again in the browser, started with `/login` inside Claude Code or `claude auth login` in the shell.

For the timing, she runs `claude auth status --text`. In Claude Code v2.1.318 or later it prints a line starting with `Sign-in`, such as `Sign-in ends: between 2026-11-20 and 2026-11-23 (2026-11-23T17:04:11.000Z)`. She should sign in before the earlier date, here 2026-11-20. When the line reads `any day now` or `may have ended`, she should sign in immediately. The line doesn't appear for other credentials or when no date is known.